`output_config.task_budget` is the Messages API field that sets a task budget, a beta token allowance for Claude's whole agentic loop on supported models. The value is advisory: the API does not stop Claude when the budget is reached. This Python SDK request gives Claude Opus 5.6 a budget of 64,000 tokens:

```python
client = anthropic.Anthropic()

with client.beta.messages.stream(
    model="claude-opus-5-6",
    max_tokens=128000,
    output_config={
        "task_budget": {"type": "tokens", "total": 64000},
    },
    messages=[
        {"role": "user", "content": "Review the codebase and propose a refactor plan."}
    ],
    betas=["task-budgets-2026-03-13"],
) as stream:
    response = stream.get_final_message()
```